**Q: My understanding is that Postiz can push a post to several networks in one go and also build threads where the replies carry their own images. Is that accurate?**

Yes, on both counts. The Postiz plugin for Claude Code offers multi-platform posting with a single command, so one instruction can publish to more than one network. It also supports threaded posts, in which a main post is followed by comments, and it allows per-comment media, meaning a follow-up comment can have its own attachment. A third posting feature is scheduled publishing with precise timestamps, which lets you set exactly when the content goes out. One sample prompt from the plugin's listing is "Create a multi-platform campaign with a main post and follow-up comments".